No tapping is required between turns when two people speak different languages to Claude on a shared phone; they simply alternate speaking. Before the first turn, right after "Start" is tapped, a brief message tells each of them in their own language that the conversation is being translated by Claude, an AI. This is how a session of live translation runs. It is a beta feature of Claude for Android and Claude for iOS (iPhone only) on the Pro, Max, and Ultra plans.